**`notify_when_idle` expiry**

A `notify_when_idle` subscription in Claude Code does not last indefinitely. This input of the `SendMessage` tool asks another session on the same machine for one notice when it next goes idle or exits, and Claude Code waits up to 12 hours for it. If no notice arrives within that window, Claude Code drops the subscription and tells Claude, so that Claude doesn't keep waiting. The input requires Claude Code v2.1.236 or later in both the asking and the watched session.